Three write operations in TRES Finance are followed by the same next step. Overriding fiat prices across a date range (`bulkFiatEdit`), creating a reevaluation of inventory lots (`createReevaluation`), and naming the acquisition lots to use for a disposal (`setSpecIdRules`) each end with Claude proposing that a cost basis recalculation be triggered. That follow-up comes from the tres-cost-basis skill in the TRES Finance plugin for Claude Code.